**Q: If one API call fails halfway through my batch, I don't want to lose the run. I'd also like to know later which file each fact came from. How does the Cookbook knowledge graph code deal with that?**

The Python loop in the Claude Cookbook guide "Knowledge graph construction with Claude" catches `anthropic.APIError` per document, prints a message and continues. Each entity and relation is a Pydantic object, converted with `model_dump()` and given a `source_doc` field holding the document's title. Here `extract()` is the guide's `client.messages.parse()` call and `documents` is a list of dicts:

```python
raw_entities = []
raw_relations = []
for doc in documents:
    try:
        result = extract(doc["text"])
    except anthropic.APIError as e:
        print(f"Skipping {doc['title']}: {e}")
        continue
    for ent in result.entities:
        raw_entities.append({**ent.model_dump(), "source_doc": doc["title"]})
    for rel in result.relations:
        raw_relations.append({**rel.model_dump(), "source_doc": doc["title"]})
```